Filling in a deployment template for a car-wash chain's review-reply bot, a developer has collected several IDs from the Claude Console and isn't sure which belongs where. The Kubernetes pod already points `ANTHROPIC_IDENTITY_TOKEN_FILE` at its projected token.

Workload Identity Federation (WIF) for the Claude API uses four more environment variables, and each ID's shape shows where it goes:

```yaml
- name: ANTHROPIC_FEDERATION_RULE_ID
  value: fdrl_...
- name: ANTHROPIC_ORGANIZATION_ID
  value: 00000000-0000-0000-0000-000000000000
- name: ANTHROPIC_SERVICE_ACCOUNT_ID
  value: svac_...
- name: ANTHROPIC_WORKSPACE_ID
  value: wrkspc_...
```

The `fdrl_...` value identifies the federation rule that matches the pod's token, the UUID is the Anthropic organization, and `svac_...` is the Anthropic service account. `ANTHROPIC_WORKSPACE_ID` is required when the rule covers multiple workspaces. In the Python SDK, `anthropic.Anthropic()` reads all five variables from the pod's environment.